**Q: If I remember right, the first time the Claude Code Migration Kit was dogfooded, the target was the Python toml package. Is that correct, and did they copy its code into the kit?**

You remember correctly. The first dogfood run of the Claude Code Migration Kit, whose artifacts are preserved under `examples/run1-toml` in anthropics/code-migration-kit-with-claude-code, migrated toml 0.10.2. That is the PyPI package by uiri and contributors, released under the MIT license. As for copying, the answer is no: the package was analyzed but never vendored, so its source code was not bundled into the kit's repository.